At her previous employer, Fatima regularly checked how much staff were using Claude. She now works at a smaller design firm, again with the Admin role, and cannot get at those figures. She has resorted to sending round a monthly survey.

The feature she misses is usage analytics, and who can view it depends on the plan. On Claude Enterprise plans, which her old employer had, Admins, Owners and the Primary Owner can view usage analytics. On Claude Team plans, which the design firm has, only Owners and the Primary Owner can. Members with the User role cannot view them on either plan.

Fatima can drop the survey by asking an Owner or the Primary Owner for the numbers, or by asking one of them to change her role to Owner.